**How is the main body of a trial's analysis document organized in the Clinical Trial Forecast skill, and when do tables appear?**

After the title line, `analysis_markdown` has one section per worker group. The `trial_checklist_condense` prompt fixes their order through the `{{group_titles}}` placeholder. Each one is to be a tight narrative of what the answered checklist items established, with numbers and citations. Confidence is to be stated where it is not high.

Tables depend on the inputs. Claude is told to add a short table when the items returned tabular data. The prompt's examples are arms/doses, endpoints, per-arm responder n/N, adverse event (AE) rates and discrepancies.